**I'm taking inventory before adding plugins for my team. Am I right that the Kobiton Testing plugin ships five skills, a couple of slash commands and a hook?**

Yes, that count matches. The Testing plugin in the Claude marketplace, which connects Claude to the Kobiton mobile testing platform, includes five skills: `create-test-run`, `drive-automation-session`, `monitor-test-run`, `run-automation-suite` and `run-interactive-session`.

Alongside them come two commands. `/doctor` runs read-only health checks, and `/setup` fetches Kobiton credentials. The hook is `SessionStart`, which runs when a session starts. The plugin also includes the Kobiton connection itself, which reaches `api.kobiton.com`.